**SSH and WSL session changes in Claude Desktop v3.1623.0**

SSH sessions in Claude Desktop received breaking changes in v3.1623.0 (2026-10-20). They stopped starting MCP servers from the user's desktop settings on a remote host whose administrator uses Claude Code's `managed-mcp.json` to allow only their own servers. On macOS and Linux hosts, a session does not start when the host can't report the real location of one of its folders; the error says to start a new session from paths with no symbolic links. Those sessions, and WSL sessions, also stop using an added folder whose saved path is relative, starts with `//`, or starts or ends with a space.